**What does the concurrent fetch code look like in the fixed async client from the Claude Sonnet 4.6 memory cookbook?**

In the code review demo of the Claude Cookbook "Memory & context management with Claude Sonnet 4.6" (published May 22, 2025), the corrected Python `AsyncAPIClient` has this body in its async `fetch_all()` method:

```python
async with aiohttp.ClientSession() as session:
    tasks = [self.fetch_endpoint(session, endpoint) for endpoint in endpoints]
    results = await asyncio.gather(*tasks)
    return results
```

One `aiohttp.ClientSession` is opened and passed to every call of `fetch_endpoint`, the method that requests a single endpoint. The list comprehension builds one coroutine per endpoint, `asyncio.gather(*tasks)` runs them concurrently, and the results go straight back to the caller without being stored on `self`.